**We're on Claude Enterprise and people sign in with their Claude accounts. Where do I enter our OpenTelemetry collector for Office agents, and does each person have to do it?**

One setting covers everyone. In a Claude Enterprise (OAuth) organization, an organization administrator opens the Claude.ai admin console, goes to Organization settings > Office agents, and sets the collector there. It applies organization-wide.

There are two settings:

- `otlp_endpoint` is the base URL of your OTLP (OpenTelemetry protocol) collector. The add-in appends `/v1/traces` to it. HTTPS is strongly recommended.
- `otlp_headers` is optional and holds authentication headers, formatted per the OpenTelemetry spec as `key1=value1,key2=value2`.

The protocol must be HTTP-based OTLP, since gRPC is rejected at configuration time. After the endpoint is set, telemetry goes only to your collector and spans aren't dual-sent to Anthropic.